After a weekend of experiments, a bike shop owner has a folder of mail-handling scripts whose names tell him nothing, and he can't remember which one handles deliveries.

The listener-creator skill in Anthropic's Email Agent Demo has a naming convention for this. It tells Claude to name listener files, the TypeScript files in `agent/custom_scripts/listeners/` that react to email events, in kebab-case matching the listener's purpose. Kebab-case means lowercase words joined by hyphens. The skill's examples are:

- `boss-urgent-watcher.ts`
- `auto-archive-newsletters.ts`
- `package-tracking.ts`
- `daily-summary.ts`

Under that convention, the listener that watches for his deliveries would carry a name like `package-tracking.ts`, and the one that clears out newsletters would be `auto-archive-newsletters.ts`.